Persistence of Python interpreter state in the Claude API's code execution tool means that things like variable bindings survive from one request to another. Three conditions must hold together: the tool version is `code_execution_20260120` or later, programmatic tool calling (code in the sandbox calling the request's other tools) is in use, and the requests reuse the same container. Claude Haiku 4.5 accepts the newer tool types but lacks programmatic tool calling and state persistence, so they behave like `code_execution_20250825` on that model.

```python
tools=[{"type": "code_execution_20260120", "name": "code_execution"}]
```